A team lead has a large codebase to move into another language, and she worries that each AI coding session will invent its own approach. Anthropic's Claude Code Migration Kit (GitHub repository `anthropics/code-migration-kit-with-claude-code`) handles this with its `CLAUDE.md`, the operating manual for Claude Code sessions in the kit or in any repository that has adopted it. The file lays out six steps:

1. Create the map and the rules.
2. Stress-test the rules.
3. Translate everything.
4. Compile.
5. Run it.
6. Match behavior.

The prompts in `prompts/` run these steps, and the manual says: "Do not improvise a different process when a prompt exists for the step." To adopt it, she copies or `@`-imports the kit's `CLAUDE.md` into her own repository's `CLAUDE.md` before the six steps begin. The kit is reference code and is not actively maintained.